**I've got a `ToolUseBlock` from Claude. What's the Kotlin code to actually run it on the MCP server?**

Convert the block's input to a map of arguments, then pass the tool name and that map to the MCP client's `callTool`. The Kotlin MCP client tutorial, which speaks MCP protocol version 2025-11-25, does it like this:

```kotlin
val toolArgs = toolUse._input().convert(object : TypeReference<Map<String, JsonValue>>() {})

val result = mcp.callTool(
    name = toolUse.name(),
    arguments = toolArgs ?: emptyMap(),
)
```

In this snippet `toolUse` is the `ToolUseBlock`, meaning Claude's request to call a tool, and `mcp` is the MCP Kotlin SDK `Client` already connected to the server. The `TypeReference` sets the target type to `Map<String, JsonValue>`. If the conversion yields null, `emptyMap()` is sent as the arguments.